PaidSync is a plugin in the Claude marketplace, made by a developer of the same name. It connects Claude to the user's own ad accounts on Google Ads, Meta, LinkedIn, TikTok, Microsoft Advertising and other ad platforms. Beyond those ad accounts, PaidSync also connects Claude to GA4, Tag Manager, Search Console and Merchant Center. The connection runs through the PaidSync connector, which the plugin brings with it.